**Test specification: build-time checks for tool definitions sent to the Claude API**

These checks run on every user-defined tool before our service sends it in the Messages API `tools` parameter to `claude-opus-5-6`.

**Check A: each sample input conforms to the schema.** A tool may include `input_examples`, an array of example input objects, and every entry must be valid against that tool's `input_schema`. We validate them in our own build. The Claude API usually returns a 400 error for an invalid example, but "usually" is not enough to rely on. There are cases, a schema with a `pattern` among them, in which the API skips the check and the invalid example reaches Claude.

*Passing fixture.* The `get_weather` schema has a string `location`, a `unit` enum of `celsius` and `fahrenheit`, and `"required": ["location"]`. All of these entries pass:

```json
"input_examples": [
  {"location": "San Francisco, CA", "unit": "fahrenheit"},
  {"location": "Tokyo, Japan", "unit": "celsius"},
  {"location": "New York, NY"}
]
```

The last entry must not be flagged. Leaving out `unit` is deliberate, because it demonstrates that the parameter is optional.

*Failing fixtures.* `{"unit": "celsius"}` lacks the required `location`, and `{"location": "Tokyo, Japan", "unit": "kelvin"}` uses a value outside the enum.

**Check B: descriptions are substantial.** The build warns on a one-line tool description or a property with no `description`.

*Warning fixture.* A `get_stock_price` tool is described only as "Gets the stock price for a ticker." and defines `ticker` as nothing more than `{"type": "string"}`. A definition this brief leaves Claude with many unanswered questions about the tool's behavior and usage.

A reviewer clears the warning once the text answers four points: the tool's job, the situations that call for it, the data it returns and the meaning of the `ticker` parameter.